**Starting a new Claude Code session without losing earlier prompts**

To begin a new Claude Code session while keeping the old conversation available to resume, run `/clear`. Prompts typed before that point remain within reach of the Up arrow, but they move further back in the order: whatever you have typed in the new session comes up first, and prompts from earlier sessions appear only after those.